**Dropping one plugin from a Claude Tag Bundle with the Python SDK**

To take a single plugin out of a Claude Tag Bundle (Claude's tools for attached Slack channels and workspaces), fetch a fresh list, leave that ID out, and send the rest back. The Bundle plugins endpoints of the beta Claude Tag API, open to Claude Enterprise organizations only, handle both steps. An update overwrites the whole list, can end a running session and start a new one, and some removed plugins can't be added back through the API.

```python
import anthropic

client = anthropic.Anthropic()
plugins = client.beta.organization.claude_tag.bundles.plugins

fresh = plugins.retrieve("capp_011CZkZjLP1cWxj5EtMmdgbq")
keep = [p for p in fresh.plugin_ids if p != "plugin_01Hq3vX8kZcN2mB7pR4tY9wL"]
plugins.update("capp_011CZkZjLP1cWxj5EtMmdgbq", plugin_ids=keep)
```